**Claude read a file or email that should have been blocked**

When labeled content gets through the local Microsoft 365 connector in Claude Desktop, one possibility is that Microsoft reported a different label for the item, or none. Another is an outdated app, since file checks need version 2.37337.1 and email checks need 5.1231.0. The third is placement or spelling: a Microsoft Purview label list nested in the entry's `toolPolicy` field, added to another kind of entry, or misnamed blocks nothing. The list belongs inside the Microsoft 365 entry in `managedMcpServers`, spelled `sensitivityLabels`.